To keep API keys, usage data, and settings arranged according to the projects or environments that they belong to, developers building with Claude can collect them into logical groups. Anthropic listed this capability under the heading "Group related resources" when it announced a new Anthropic API Console feature on September 10, 2024. The feature that provides the grouping is Workspaces.